Sticky notes with assorted IDs cover the monitor of a developer at a small theater, who is connecting a seat-availability server and can't tell which values the provisioning container actually reads.

In the Docker Compose install of MCP tunnels on Claude Platform (research preview) with programmatic access, the `setup` service passes through exactly five variables:

```yaml
environment:
  - TUNNEL_ID
  - ANTHROPIC_FEDERATION_RULE_ID
  - ANTHROPIC_ORGANIZATION_ID
  - ANTHROPIC_WORKSPACE_ID
  - ANTHROPIC_IDENTITY_TOKEN
```

She exports three for certain: the Workload Identity Federation rule ID (`fdrl_...`), her organization ID, and the identity token, an OIDC JWT from the host's identity provider. The other two depend on circumstances. `TUNNEL_ID` (`tnl_...`) attaches to an existing tunnel, and omitting it has setup create one. `ANTHROPIC_WORKSPACE_ID` (`wrkspc_...`) is for a federation rule scoped to a non-default workspace. With the exports done, she runs `docker compose run --rm setup`.